**Runbook: switching a Claude Code or Claude Agent SDK harness to Claude Opus 5**

A harness is the software that runs the model's agent loop, and a subagent is an additional agent that the model launches to handle part of a task. Claude Opus 5 hands work to subagents more readily than prior models. That is worthwhile for sizeable, independent tracks of work, but on small tasks it multiplies cost and time. Work through these steps before the switch.

1. **Update first.** Upgrade Claude Code and any pinned SDK. Older Claude Code versions lack the caps in step 2.
2. **Set deterministic caps.** Limit depth with the environment variable `CLAUDE_CODE_MAX_SUBAGENT_SPAWN_DEPTH` and concurrency with `CLAUDE_CODE_MAX_CONCURRENT_SUBAGENTS`. Limit spend with the SDK option `max_budget_usd`, which TypeScript spells `maxBudgetUsd`.
3. **Check which system prompt is in use.** Claude Code contributes its own delegation instruction on Claude Opus 5 only under the `claude_code` system prompt preset. With a custom system prompt, or with none, that instruction is absent.
4. **Write delegation guidance if step 3 found none.** Prompt guidance is the second control besides caps. State which scenarios deserve a subagent, for example a wide multi-file investigation, and exclude work that a handful of tool calls can finish.
5. **Remove legacy verification.** Search the harness for scaffolding that adds separate verification steps, and search prompts for lines such as "use a subagent to verify." Claude Opus 5 checks its own work without being asked, so both cause over-verification. Deleting them reduces wasted tokens and does not lower quality.